Five Claude plans support downloading and working with files attached to emails: Pro, Max, Ultra, Team, and Enterprise. A subscriber on one of these plans can ask Claude about an emailed PDF or Office file, and Claude can retrieve it to read or work with it. Some organizations cannot open attachments, including those that block reading email or require approval for it. The attachments reach Claude by way of the Gmail connector.